Thousands of emails are about to land on a paralegal who supports a workplace inquiry. The supervising attorney will ask how many were looked at and how many were pulled out for attention, and he wants those numbers kept from day one.

The internal-investigation skill in the employment-legal plugin, part of Anthropic's claude-for-legal repository, has Claude create `documents-reviewed.yaml` when a matter opens. The template carries the work-product header taken from the plugin config:

```yaml
# [WORK-PRODUCT HEADER — per plugin config ## Outputs — differs by role; see `## Who's using this`]
matter: "[matter name]"
total_reviewed: 0
total_surfaced: 0
last_updated: "[ISO date]"
documents: []
```

Two counters, `total_reviewed` and `total_surfaced`, both begin at 0. A document is "surfaced" when it meets any of the skill's pull criteria, such as containing the name of a party. The file also holds a last-updated date and a `documents` list that starts empty.